It is mid-session, and a trader on a long/short equity desk sees the book down more than expected. Yesterday's closing report is no help. He wants to see what the portfolio is exposed to during the trading day and what is making or losing money.

Intraday positioning, one of the capabilities of the Omega Point connector for Claude, covers this. It explores exposures and P&L (profit and loss) drivers using the latest intraday update. The view is therefore as of that most recent update. With the connector added to Claude and his Omega Point account authenticated, the trader asks in plain language which exposures are driving today's P&L. Omega Point says the answers Claude returns are deterministic and tie out to the Omega Point platform.